# Category Placeholders in the Marketing Plugin

Anthropic's GitHub repository anthropics/knowledge-work-plugins contains a marketing plugin, designed primarily for Cowork, Anthropic's agentic desktop application, though it also works in Claude Code. The plugin's file `marketing/CONNECTORS.md` explains how the plugin refers to outside tools, which users connect through MCP servers.

## The placeholder convention

Plugin files refer to tools with a placeholder of the form `~~category`. The placeholder stands for whatever tool the user has connected in that category. `~~marketing automation`, for example, might mean HubSpot, Marketo, or any other marketing platform that has an MCP server.

## Why categories are used

CONNECTORS.md describes plugins as **tool-agnostic**. A workflow is written in terms of categories such as design, SEO or email marketing rather than specific products. Two teams with different tools in the same category therefore read the same placeholder as two different products.

## The role of `.mcp.json`

The plugin's `.mcp.json` file pre-configures specific MCP servers. Those servers are not the only permitted ones: any MCP server in the same category works.

## The eight categories

The marketing plugin defines eight connector categories, each with its own placeholder:

| Category | Placeholder |
|---|---|
| Chat | `~~chat` |
| Design | `~~design` |
| Marketing automation | `~~marketing automation` |
| Product analytics | `~~product analytics` |
| Knowledge base | `~~knowledge base` |
| SEO | `~~SEO` |
| Email marketing | `~~email marketing` |
| Marketing analytics | `~~marketing analytics` |

Each placeholder is the category name preceded by two tildes. Seven are lowercase, and `~~SEO` keeps its capitals.